**Q: Our team has its own layout for privacy impact assessments. If I run the pia-generation skill from claude-for-legal, will I get ours or a generic one?**

You get yours, provided it was captured. The privacy-legal plugin's pia-generation skill tells Claude to use the structure of the seed PIA, the reference Privacy Impact Assessment your team supplied during the cold-start interview, as recorded in the plugin's config CLAUDE.md. The skill's own default template is the fallback, used only if no seed structure was captured.

In either case Claude is told to put a work-product header at the top. That header comes from the `## Outputs` section of `~/.claude/plugins/config/claude-for-legal/privacy-legal/CLAUDE.md`, and it differs by user role, which the same file records under `## Who's using this`.